**What used to arrive unasked now takes one extra field**

With thinking turned on, Claude Opus 4.1, 4.5 and 4.6 supply reasoning summaries without further setup, and an interface may depend on that. To keep showing them on Claude Opus 5.6, the Messages API request must opt in by sending `{"type": "adaptive", "display": "summarized"}` as its `thinking` value. Expect summaries of progress updates (text between tool calls longer than a sentence or two) to be mixed in with them. The opt-in field is `display`, written `Display` in the C# and Go SDKs and `display_` in the Ruby SDK.